**I applied to Anthropic's AI for Science Program a while ago and haven't heard anything. Will I at least get a rejection note with feedback?**

You shouldn't expect one. Anthropic receives a substantial number of applications to the AI for Science Program and, for that reason, cannot send individual responses to submissions it doesn't approve. Silence doesn't mean your form was skipped, though: Anthropic states that it carefully reviews all entries, with evaluations taking place on the first Monday of each month. If your project needs Claude regardless of the outcome, you can create a Claude Console account and purchase API credits.